**Is there a single global URL for Claude Platform on AWS, with the region passed along some other way?**

The region is written into the hostname itself. Claude Platform on AWS endpoints follow this pattern:

```
https://aws-external-anthropic.{region}.api.aws/v1/...
```

The `{region}` placeholder is filled with the AWS region, the value you provide as a constructor argument or through the `AWS_REGION` environment variable. Two deployments configured for different regions therefore call two different hosts. If you list outbound hostnames in a proxy or firewall, add one for each region you use. No fallback region exists, so an SDK client with none configured throws at construction and sends no request.